Twelve digits she doesn't recognize, `804820989669`, turn up in the AWS logs of a stock-photo site's captioning tool. The on-call engineer wonders whether to raise an incident.

The site connected an Amazon S3 bucket for Enterprise Frontier Safeguards (EFS), a beta feature on Claude Platform on AWS. The Claude Console's setup files for that storage name Anthropic AWS account `804820989669`, so the number is expected.

To confirm, she compares it with the account in the setup file that her team used. Then she opens **Event history** in AWS CloudTrail in `us-east-2`, regardless of the bucket's region, and reads the `AssumeRole` calls into the IAM roles that the setup created. All of them should come from the account that the file named. If a different caller appears, she contacts her Anthropic account team.